**A colleague found an Anthropic provider for Terraform under a different address. They're interchangeable, surely? It's only an installer path.**

They aren't interchangeable. `anthropics/anthropic` is the only official source address for the Anthropic Terraform provider, the one Anthropic maintains in the repository anthropics/terraform-provider-anthropic. The address matters because a provider runs with access to your Anthropic credentials. A provider installed from any other address could read them. Have your colleague's configuration use this line in its `required_providers` entry:

```hcl
source = "anthropics/anthropic"
```

With that address in place, `terraform init` installs the official provider from the Terraform Registry.